**Which file formats a sheet built in Claude can be downloaded in**

After building a hiring budget with Claude, a person may want a PDF copy to hand around. That format can't be exported from the sheet yet; the download choices are .xlsx and CSV. For letting others see the sheet, opening it and clicking "Share" is another route. The feature still to come is PDF export, and the limitation applies to Claude Sheets, Claude's built-in spreadsheet, which Pro, Max, Ultra, Team, and Enterprise plans have in beta.